Translators accepted more AI suggestions and spent less effort on post-editing, the manual correction of AI translations, when outputs were more natural and aware of context. That finding about Claude 3.5 Sonnet comes from the localization platform Lokalise. The company's CMO, Etgar Bonar, described the model as the most accurate one Lokalise had evaluated, especially at handling nuanced content and keeping proper context for several language pairs.